Priya is building a briefing tool for a trade newsletter. Claude pulls web pages for her writers, and she wants every summary to show which address was read and when. Her current workaround is stamping the time herself when the reply arrives.

The Claude Messages API (`POST /v1/messages`) already reports this when Claude uses the `web_fetch` server tool. The response includes a `web_fetch_tool_result` content block with a `tool_use_id` and a `content` in one of two shapes. A failure has `type: "web_fetch_tool_result_error"` and an `error_code`. A success has `type: "web_fetch_result"`, the fetched `url`, a `retrieved_at` ISO 8601 timestamp that may be null, and the fetched material as a `document` block under `content`.

In Python, with the response parsed into a dict named `message`:

```python
for block in message["content"]:
    if block["type"] == "web_fetch_tool_result":
        result = block["content"]
        if result["type"] == "web_fetch_result":
            print(result["url"], result["retrieved_at"])
        else:
            print("failed:", result["error_code"])
```